**Full inventory of features behind the April 2026 Managed Agents header?**

*Planning an architecture review. I need the exact list, plus anything in Claude Managed Agents that falls outside it.*

The beta header `managed-agents-2026-04-01` enables eleven features: Agents, Environments, Sessions, Events, Session Resources, Session Threads, Outcomes, Multiagent, Vaults, Credentials and Deployments. Memory Stores is not among them. It uses `agent-memory-2026-07-22`, which replaces the first header on memory store endpoints, and a memory store request that sends both returns a 400. Two details are worth recording in your review. Attaching a memory store to a session is a session call and stays on `managed-agents-2026-04-01`. Filtering the Files API's `files.list` by `scope_id` requires that same header too.